A coworking operator runs two kinds of site. Headquarters wants Claude's Slack settings changed only through code, while a franchise manager insists on editing her channel's instructions herself. The developer currently copies her edits into the Terraform file by hand.

Claude Tag (beta, Claude Enterprise organizations only) offers an answer for each wish. To stop most changes made outside Terraform, an organization owner turns on Claude Tag read-only mode. It doesn't block the Terraform provider, so applies continue to work.

To keep outside changes to one setting instead, the developer names it in the resource's `lifecycle` block:

```hcl
lifecycle {
  ignore_changes = [settings.instructions]
}
```

Without that block, the next apply would restore declared instructions or clear omitted ones. One limit applies: `ignore_changes` has no effect on the first apply, which still clears a setting that is left out. Importing an existing channel first preserves its values.